**Beginning a click or a navigation while Claude is still responding**

A browser or desktop action doesn't have to wait for the end of Claude's response. With the beta browser and computer toolsets, the tool runner (the SDK helper that runs the agentic loop) can begin a call early when two settings are combined. Turn streaming on, then enable eager tool execution, which TypeScript spells `runToolsEagerly: true` and Python spells `run_tools_eagerly=True`. In the code, `browser` and `desktop` are your toolset instances and `messages` holds the conversation.

```typescript
const runner = client.beta.messages.toolRunner({
  model: "claude-opus-5-6",
  max_tokens: 1024,
  tools: [browser, desktop],
  messages,
  stream: true,
  runToolsEagerly: true
});
```